**Claude Tag can't find a customer I know is in the CRM. What now?**

Asked @Claude about them in our channel and it came up empty.

**Answer:** Check whether the CRM is correctly connected to that channel. Claude Tag sees only the CRM data that is visible to the login your admin connected, so a customer can exist in the CRM and still be outside what Claude can read. Start by asking in the same channel:

```
@Claude what can you access from this channel?
```

After that, ask your admin to check the CRM connection for the channel. Telling them which customer or record is missing gives them something specific to look for.